`sshHostAllowlist` (beta) in third-party (3P) deployments of Claude Desktop was extended in v3.1623.0 (2026-10-20) to cover a session's jump hosts as well, and this was a breaking change. Each `ProxyJump` host must be on the list by its `HostName`. The same rule applies to the host in a `ProxyCommand` written in this form:

```
ssh -W %h:%p host
```

When a session is refused, the error names the host to add.